**Q: If Claude needs five searches to answer, does that mean five round trips from my code?**

Usually not. With the web search tool in the Messages API, Claude normally does all of its searching during a single request. Your code sends that one request and receives the finished answer. Because web search is a server tool running on Anthropic's infrastructure, you aren't returning results between searches.

Plan for one exception. The API can pause a long-running turn, in which case the response comes back with a `stop_reason` of `pause_turn`. Check that field before treating a response as complete. On a pause, send the response's content back as an assistant message with the same tools, and Claude continues.